Event hosts send a catering company's quoting agent vague briefs such as "lunch for the sales team, the usual." The developer plans to add a system prompt block beginning "You are operating autonomously." because the agent keeps pausing for permission on large quote batches.

This autonomy block does mitigate early stops in Claude Fable 5.1: it tells the model that the user isn't watching and that it should proceed with reversible actions that follow from the request. It has a cost worth measuring first. The same text can make Claude Fable 5.1 less likely to ask about ambiguous requests, so "the usual" might draw no clarifying question.

The trade-off should be checked on the product's own tasks. The developer can run a set of real, unclear briefs with and without the block and compare where the questions disappear. Confirmations the product needs can be listed in a sentence after the block's opening.